A user of Anthropic's Claude for Healthcare fraud-detection skill may want only the rule-based results, called the deterministic floor, and not the full pipeline. That shorter run yields `referrals.json` under `$CLAUDE_HEALTHCARE_DATA/fraud-detection/out/run-*/`. It needs the claims database path, a reference-data version and a line of business, which in this Medicaid example are supplied in that order:

```bash
node scripts/screen.js "$CLAUDE_HEALTHCARE_DATA/fraud-detection/data-cache/corpus.duckdb" 2026q3 medicaid
```

The script that does the work is `screen.js`.